**A custom GitHub App for the Claude Code GitHub Action**

A custom GitHub App is the alternative to the official Claude GitHub App for organizations that require only the permissions the Claude Code GitHub Action uses. You create it with three permissions: Contents, Issues, and Pull requests. The option exists because installing the official app means accepting its full permission set, and GitHub offers no way to accept a subset. The custom app has a limit, though. It covers the Claude Code GitHub Action alone, while Code Review and web auto-fix still require the official app.